**Q: I'm an Admin in our Claude Enterprise org, so I assumed I could open every settings page. Why not Claude Meetings? And what does a custom role need for the Directory page?**

The built-in Admin role can't open the Claude Meetings (beta) page in Organization settings. For a custom role, that page requires Owner access (Manage), a beta permission that grants the role all of an Owner's admin permissions. The Directory page asks for something different: Directory management (Manage), the permission for submitting and managing directory listings. Directory management has no view-only level. Both permissions are set on the Permissions tab of the role under Organization settings > Roles, and they take effect only for members whose role is set to "Custom."